Owners return to writing their own emails once they decide a drafting tool is not learning from them. Deleting a phrase like "just following up" from batch after batch is enough to bring a business owner to that conclusion. Anthropic's small-business plugin records this risk in the gotchas file of its outreach-composer skill, where the entry is titled "making the same correction twice" and sits among the failure modes that lead an owner to stop using the skill.